**`WorktreeRemove` exit codes**

Once a Claude Code `WorktreeRemove` hook is configured, it is responsible for deleting the worktree that your `WorktreeCreate` hook made, and Claude Code doesn't fall back to git. The outcomes are:

- **Exit 0**: if the directory is still there, remove it yourself.
- **Non-zero exit, directory at `worktree_path` still exists**: the removal fails and the worktree stays on disk.
- **Non-zero exit after the hook deleted the directory**: the worktree counts as removed.

`worktree_path` is the absolute path passed to the hook as input.